**Lecture notes: same cloud, different path to EFS**

AWS and Google Cloud each host Claude in two ways, and the way decides how a company reaches Enterprise Frontier Safeguards (EFS), which is in beta.

**On AWS**
- With Amazon Bedrock, access comes through AWS.
- With Claude Platform on AWS, the company applies in the Verification Portal, Anthropic's site for applying to programs and the route that Claude Platform also uses. The applicant needs the Admin role in the Claude Console, selected while signing in from the AWS Console.

**On Google Cloud**
- With Claude Models on Google Cloud (Google managed), access comes through the Anthropic account team, or through the Anthropic sales team for a company that has no account team.
- With Claude Models on Google Cloud (Anthropic managed), the company applies in the portal. The applicant needs `roles/claude.admin` on the Google Cloud project whose Claude organization applies, which allows opening the Console from Google Cloud.

**Shared by Claude Platform on AWS and the Anthropic managed Google Cloud offering**
- The applicant also holds the Organization Admin role in each Claude organization that the company already linked in the portal.
- If a separate organization serves customers, it is the one that applies. EFS for the internal organization is arranged by contacting the account team instead of opening the portal from it.
- As on Claude Platform, accepting the terms gives EFS only to organizations that don't process protected health information (PHI). A Business Associate Agreement (BAA) with Anthropic leaves that limit in place.

**Shared by Amazon Bedrock and the Google managed offering**
- EFS is not currently available to a company that has a BAA.